**Decision Guide: Choosing a Component in Windsor.ai for Search Ads**

Windsor.ai for Search Ads is a Claude marketplace plugin whose skills, slash commands and agent suit different kinds of request. The questions below point to the fitting component.

**Is a standard performance report across all accounts enough?** Run `/campaign-report`. It reports campaign performance for every connected Google Ads, Microsoft Ads (Bing Ads) and Yahoo! JAPAN Ads account.

**Does the question concern one platform?** For Google Ads, the `google-ads` skill analyzes and manages the account through Windsor.ai and can fetch cost, impressions and clicks by campaign, ad group or keyword. For Microsoft Advertising (Bing Ads), the `microsoft-ads` skill fills that role with live campaign, ad group, keyword or ad metrics.

**Is a ranking, comparison or trend needed?** That is the job of `search-ads-insights`, which works with all three platforms. Its metrics include spend, clicks, impressions, conversions, CTR (click-through rate), CPC (cost per click), CPA (cost per acquisition) and ROAS (return on ad spend).

**Should something in the account change?** Turn to `search-ads-manage`, which makes confirmed changes on Google Ads and Microsoft Ads. Campaigns, ad groups, ads and assets can be paused or enabled, and budgets, bids, max CPC, target CPA and ROAS can be set.

**Will the answer take several steps?** The `search-ads-analyst` agent is intended for multi-step work spanning Google Ads, Microsoft Ads and Yahoo! JAPAN Ads. Windsor.ai's examples include diagnosing why conversions dropped or why CPA rose.